An agent is still translating interface strings for a podcast player when the developer generates a replacement GitHub token for the repository it has mounted. Starting over is unnecessary, because Claude Managed Agents (beta) can rotate the token on the existing session. The mounted repository is a session resource with its own ID. In the Anthropic PHP SDK, list the session's resources to get that ID, then update the resource:

```php
$listed = $client->beta->sessions->resources->list($session->id);
$repoResourceId = $listed->data[0]->id; // the repository is this session's only resource

$client->beta->sessions->resources->update(
    $repoResourceId,
    sessionID: $session->id,
    authorizationToken: 'ghp_your_new_github_token',
);
```

The resource ID is positional, and `sessionID` is named. The spelling differs from session creation: `update` takes the camelCase named argument `authorizationToken`, whereas the `resources` array passed to `$client->beta->sessions->create` uses the snake_case key `authorization_token`.